**Q: New to Claude Enterprise admin here. Can I control everyday stuff per team, like who gets web search or memory, or is chatting with Claude all one package?**

These are separate capabilities, and a custom role on the Claude Enterprise plan can grant or restrict each one:

- **Chat**: access to chat on web, desktop, and mobile apps.
- **Code execution and file creation**: running code and creating files in conversations.
- **Memory**: using memory across conversations.
- **Web search**: using web search in conversations.

A role could grant Chat and Web search while leaving out Memory, for instance. Assign the role to the team's group and set those members to "Custom." A feature also has to be enabled at the organization level before a custom role can grant it.